The Everyone else configuration is the fallback in group-based Claude Code settings, the Enterprise feature that gives each group of members its own server-managed settings. It goes to members who are in no group. Setting it is optional, but if the organization does not set one, those members get no server-managed settings.